The prompt audit is a free win on Claude Platform, meaning it lowers spend without reducing quality. It consists of checking prompts against whichever Claude model is running now. The need arises because every model generation reacts to prompts in its own way, so wording added for retired models piles up over time. One audit is not enough: repeat it whenever the model changes. Extend it to tool descriptions and skills as well, since the same stale patterns tend to turn up in them.